**Generating a standup update or working an incident in Claude Cowork**

To turn recent activity into a standup update in Claude Cowork, use the `/standup` skill. For an incident that needs triage, communication and a written postmortem, the matching skill is `/incident-response`, which runs those steps as a workflow. You get the two skills by adding the Engineering plugin in Cowork. If your admin manages plugins, you might not have access to it yet.